Priya runs infrastructure for a small logistics firm. Her team already describes its Anthropic setup in Terraform files, and she wants one of those files to read a stored note about delivery routes without anyone copying the text in by hand.

The Anthropic Terraform provider has a data source for this, `anthropic_beta_memory`. It reads a memory, which is a text document that sits at a path inside a memory store. The provider manages an Anthropic organization and Claude Managed Agents resources as code. It is in public beta, so breaking changes may require her to update her configuration later. `terraform init` installs it for any configuration that uses `source = "anthropics/anthropic"`, the only official source address.

```hcl
data "anthropic_beta_memory" "routes" {
  memory_store_id = "memstore_..."
  memory_id       = "mem_..."
}
```